**How to check, update, and speed up releases of Claude Desktop**

These steps apply to the Claude Desktop app on macOS and Windows.

**1. Find the version you're running.**

- On macOS, click **Claude** in the menu bar, then **About Claude**.
- On Windows, click **Help**, then **About Claude**.

Click the version number to place it on your clipboard, ready to paste wherever you need it.

**2. Update the app.**

- On macOS, select **Claude > Check for Updates…**.
- On Windows, select **Help > Check for Updates…**.
- With a Microsoft Store install, update in the Store.

The **Check for Updates…** item is hidden when your organization has turned off auto-updates. In that case, ask your administrator for the update.

**3. Optionally, receive new versions earlier.**

Look at the number from step 1. On Claude Desktop v4.29.0 or later, a **Release channel** setting lets you move from **Stable** to **Latest**, which delivers new versions sooner.

1. Go to **Settings > This computer > System**.
2. If the menu has no **This computer** entry, go to **Settings > Desktop app** instead.
3. Set **Release channel** to **Latest**.

If **About Claude** shows a version older than v4.29.0, complete step 2 first, because the release channel choice requires v4.29.0 or later.